Bedrock has a dedicated provider package in Anthropic's C# SDK. The SDK's workspace, anthropics/anthropic-sdk-csharp, splits its providers into separate packages covering Bedrock, Foundry, Vertex AI, AWS and Google Cloud, and each one has an individual changelog. A C# developer whose platform is Bedrock, or who wants to check the Bedrock provider's version history, needs the package named Anthropic.Bedrock.